# Decision Guide: Can Report Assembly Start?

Report Assembly is Task 5, the last step of the initiating-coverage skill in Anthropic's anthropics/financial-services repository. The skill instructs Claude to begin it only when Tasks 1 through 4 are all complete. Four questions settle whether that condition is met.

**Is the Task 1 company research complete?** It should be a document of 6-8K words. It should contain management bios for 3-4 executives at 300-400 words each, a competitive analysis of 5-10 competitors, and a risk assessment of 8-12 risks.

**Is the Task 2 financial model usable?** The file must exist and open. It needs 5-year projections and three scenarios: Bull, Base and Bear.

**Is the Task 3 valuation finished?** A price target must be determined and a BUY, HOLD or SELL recommendation set. The discounted cash flow (DCF) analysis and the comps, meaning the comparable companies analysis, must both be complete.

**Are the Task 4 charts in hand?** The zip file must exist and its charts must open. Four are mandatory: revenue by product as a stacked area (chart_03), revenue by geography as a stacked bar (chart_04), the DCF sensitivity heatmap (chart_28) and the valuation football field (chart_32).

**If every answer is yes,** Claude proceeds to assemble the report.

**If any answer is no,** the skill directs Claude to stop immediately and tell the user which tasks need to be completed first. Creating placeholder content, substituting for missing sections and assembling an incomplete report are all ruled out. The skill's stated reason is that the report requires all inputs to be publication-ready.